**Turns that carry no mode notice**

Some user turns in Anthropic's orchestration mode example (Claude API, Python SDK, model `claude-opus-5-6`) add no system message at all. That happens when the multiagent mode is off with no exit owed, or when it is on, already announced, and the refresher is not yet due. The remaining turns get `MODE_EXIT` if an exit is pending, `MODE_ENTER` if the active mode is unannounced, or `MODE_REFRESH` when the mode is on and `_turns_since_reminder >= TURNS_BETWEEN_REFRESHERS`. The exit test precedes the other two. These choices are made by `ModeAgent._due_system_messages()`, whose output uses mid-conversation system messages, a feature limited to the models and platforms that support it.